A weekly health report for a single UpHome project is available in Claude to UpHome customers in the European Union. The Claude marketplace listing words it as "Weekly health report for one UpHome project". The report comes from the /project-health command, one of three components of UpHome Control, the read-only plugin for asking about buildings, apartments and controllers managed in UpHome Admin.